**Q: My Claude Code account had Opus 5.5 picked with a custom effort level. When the update moved me to Opus 5.6, that effort level came along too, right?**

No. Claude Code 2.1.354 moved Opus 5.5 and Sonnet 5.5 picks saved to your account over to 5.6 (on Enterprise, once an admin allows it), but an effort level or auto-compact window saved for either 5.5 model doesn't carry over. Effort starts at medium on Opus 5.6 and Sonnet 5.6. Set your values again with `/effort` or `/autocompact`.

Model IDs written in settings were left as they were; the move applied to picks saved to the account. To go back to Opus 5.5, run:

```
/model claude-opus-5-5
```